Sofia solved a stubborn caching bug with Claude Code in her terminal and told a teammate to "just look at the conversation." He couldn't find it anywhere, and both of them now wonder who can see what.

Local Claude Code sessions are stored on the user's own machine, per project directory. Teammates can't open them unless the owner shares them. To hand hers over, Sofia runs the command that writes the whole conversation to a file, then sends him that file:

```
/export
```

Two qualifications apply. Her company may be able to review her sessions. Cloud sessions also follow different rules: those set to Team visibility, or started from Slack, can be visible to other members of her organization.